**Q: I'm writing up the connectors our team has added to Claude. My notes say Bitdefender exposes six tools. Is that correct, and what are their exact names?**

Your notes are correct. The Bitdefender connector, listed in the Claude marketplace on claude.com, exposes six tools under these identifiers:

- `digital-footprint-checker`
- `get-product-details`
- `link-checker`
- `list-products`
- `password-generator`
- `phone-number-checker`

Each name is lowercase with hyphens between the words. The marketplace listing's feature description names five items (Link Checker, Phone Number, Password Generator, Digital Footprint Checker and Product Recommendations), while its tool list has six entries. Two of those six, `get-product-details` and `list-products`, have "product" in their names. The listing describes the Bitdefender connector's tools as free.